# Network access for the host's AWS profile

The network check is one of the setup steps for Claude Desktop SSH remote sessions on Amazon Bedrock that sign in with the host's AWS profile (Claude Desktop 7.37095.0 or later, Linux or macOS host). It confirms that the SSH host can reach the AWS hosts that the profile signs in through. One limitation applies: on a host that reaches AWS only through a proxy, a profile that assumes a role doesn't sign in, even if it works in a terminal on that host.